**Q: A colleague said the Claude apps gateway is something Anthropic hosts and we just point Claude Code at it. True for a Google Cloud setup?**

That's mistaken. The Claude apps gateway is a self-hosted service. It ships in the same `claude` binary that your developers already use, and it runs in your organization's own Google Cloud project, sitting between Claude Code and Claude on Google Cloud. Developers sign in through your identity provider (IdP), such as Google Workspace, so every request carries a verified identity. That identity is what lets administrators set model allowlists per IdP group and spend caps per user, IdP group or organization.